**Ownership of research results on Team and Enterprise plans**

Analyses, code, and results that researchers create with Claude Science on a Team or Enterprise plan belong to their organization, which also keeps every right to its Inputs. Both points hold as between the organization and Anthropic, as far as applicable law permits. Model training on Customer Content is barred, and using content for model improvement depends on the organization's express choice to permit it. The agreement that sets these commitments is Anthropic's Commercial Terms of Service.